**What the desk_agent package contains**

The `desk_agent` package, the auto-claims eval behind the latency cookbook in the Claude Cookbooks, holds four things: the tasks, the system prompt, the simulated tools and the graders. It uses the standard library only and makes no API calls, which lets any agent loop drive it. Its `_gen/` folder stores the policy manual's text, the parts catalogue and the grader for each task type. The package reads `items.json` and `ledgers.json` from `data/final/`. The generators and solvers are not shipped with it.